**Q: Claude Code says "Your GitHub organization requires single sign-on" when I try to start a cloud session. Do I just reconnect GitHub, or is there more to it?**

There is a step before reconnecting, and the order matters:

1. First, sign in to your organization with single sign-on on GitHub.
2. Open the Connectors page in Claude on the web, at claude.ai/customize/connectors.
3. Disconnect GitHub, then reconnect it.
4. When GitHub asks, click **Authorize** next to your organization.
5. Run the Claude Code command again.

You see this message because commands such as `/autofix-pr` check Claude's access to the repository on GitHub before creating a cloud session, and GitHub refused under your organization's single sign-on policy.